Four elements fit on a single page at the end of a monthly close: a heading with the business name and month, three key figures (revenue, gross margin % and net income), the P&L narrative that Claude wrote in Step 7 to explain the month in plain English, and the number of action items still open, if any remain. That page is the summary PDF, `close-packet-[YYYY-MM]-summary.pdf`, specified by the month-end-prep skill in Anthropic's Small Business plugin.